`aws_profile` is an argument of the Anthropic Terraform provider that names the profile whose AWS credentials sign the provider's requests. It applies to Claude Platform on AWS (`platform = "aws"`) and to Claude Managed Agents on Amazon Bedrock (`platform = "bedrock"`). Neither platform requires it, because the provider can take its signing credentials from the default AWS credential provider chain instead.